**I assumed Databricks and Snowflake couldn't be targets for Claude request traces. Do I need a different vendor?**

That assumption is mistaken: both Databricks and Snowflake are Anthropic partner platforms that can receive Claude OpenTelemetry traces. Among the partners, Databricks is the unified AI control plane for observability and evaluation. Snowflake is the agentic control plane with built-in observability and governance.

The traces come from the Claude API and the Anthropic SDK, which use OpenTelemetry, a vendor-neutral standard, to record Messages API requests, tool uses, and Managed Agents sessions. A trace covers one request from start to finish, and its spans are the individual steps. If your company already uses Databricks or Snowflake, you can view these traces there without choosing another vendor.